Now and then a Python script crashes with an index error. It belongs to a library's book-recommendation agent, and it grabs the ID of the cleaned-up notes the moment the cleanup job reports that it is running.

The job is a dream in Claude Managed Agents (research preview on the Claude API), which reorganizes a memory store into a separate output store. The output store's ID appears in the dream's `outputs` array (`Outputs` in C# and Go) shortly after the status becomes `running`, once the workflow has cloned the input store. Until then, a `running` dream can briefly report an empty array.

The script should treat empty `outputs` as "not yet" and retrieve the dream again. If it needs the finished store, it can poll until the job ends, then check for `completed`:

```python
while dream.status in ("pending", "running"):
    time.sleep(10)
    dream = client.beta.dreams.retrieve(dream.id)
```